An empty `header_names` after moving an Anthropic telemetry destination to a new address has a documented cause. When the scheme, host or port of the collector URL changes on its own, the API strips every header, and the Anthropic Terraform provider resends none until `headers_wo_version`, the number that signals a header update, gets a new value. To prevent the loss, change that number in the same apply, or use `terraform apply -replace`. This warning concerns `endpoint_url` on `anthropic_telemetry_destination`.